Rate limits, the priority given to each connected tool, and help with connecting new tools all need attention when one query goes out to chat, email, cloud storage and more. So does knowing which MCP sources are available in the first place. Anthropic's Enterprise Search plugin assigns all of this to a single skill, which its README names Source Management.